**Why Anthropic connected Claude Code to Slack**

The Claude Code and Slack integration, announced on December 8, 2025, lets users delegate coding tasks to Claude Code from Slack. Anthropic explained its reasoning this way: "The critical context around engineering work often lives in Slack, including bug reports, feature requests, and engineering discussion." The integration was meant to carry that kind of material from a conversation into a coding session.